**I assumed the openshell-policy quickstart works out for me what my agent should be permitted to do. Is that right?**

No. The openshell-policy design in anthropics/claude-quickstarts, which runs Claude Managed Agents tools in NVIDIA OpenShell sandboxes, deliberately does not decide what an agent should be allowed to do in the first place. That question is answered by the ceiling, the most access a kind of agent may ever have, and the ceiling stays a human decision. The tooling works underneath it: it proves that each sandbox's policy fits inside the ceiling, and it helps find a starting policy within that limit from what sessions were seen to use in staging.